# Decision guide: exit codes from a killed Claude Code install

When a signal terminates the `claude install` step, the Claude Code install script prints `Installation was killed before it could finish (exit code <N>)`, with the real exit code in place of `<N>`. The right response depends on that number together with the operating system.

First confirm which installer is involved. This message belongs to the install script for macOS and Linux, and installs inside WSL use that script too. The native Windows install scripts never print it.

| Exit code | Platform | What to do |
| :- | :- | :- |
| 137 | Linux | Free memory by stopping other processes, add swap space, or use a larger instance, then rerun the installer |
| 134 | macOS | Follow the fix for the `dyld: cannot load` error |
| 132 | macOS or Linux | Follow the fix for the `Illegal instruction` error |
| 129, 130, 143 | macOS or Linux | Something interrupted the install, for example a closed terminal; run the install command again |
| 137 | macOS | Open a GitHub issue |
| 134 | Linux | Open a GitHub issue |
| Any other code | macOS or Linux | Open a GitHub issue |

Two codes change meaning with the platform. Code 137 on Linux means the process received SIGKILL, usually from the kernel's out-of-memory killer on a low-memory host, and only in that case does the script add its out-of-memory explanation. The same 137 on macOS comes without that explanation and goes to an issue report. Code 134 works the other way round: it points to `dyld: cannot load` on macOS and goes to an issue report on Linux.

Issues are filed at https://github.com/anthropics/claude-code/issues. Include the operating system and the full installer output.